**Does adaptive thinking work on the cloud platforms, or only on Anthropic's own API?**

*We reach Claude through more than one provider, and I assumed the feature where Claude decides how much to think was limited to the Claude API. What is its data retention status, too?*

Adaptive thinking, in which a supported Claude model decides for each request whether to think and how long, is stable on all of these platforms:

- Claude API
- Amazon Bedrock, including bedrock-runtime
- Claude Platform on AWS
- Claude Models on Google Cloud, both Anthropic managed and Google managed
- Microsoft Foundry

As for retention, adaptive thinking is eligible for zero data retention (ZDR). That eligibility has a condition: restrictions apply to Covered Models.